An open-source contributor preparing a pull request wants to confirm two things quickly from the terminal: whether a pinned npm package has a newer release, and whether a starter project the docs point to is still there.

The mcp-server-dev plugin in Anthropic's claude-plugins-official repository keeps commands for both under "How to verify" in the `build-mcp-server` skill's `versions.md`:

```bash
# ext-apps latest
npm view @modelcontextprotocol/ext-apps version

# CF template still exists
gh api repos/cloudflare/ai/contents/demos/remote-mcp-authless/src/index.ts --jq '.sha'
```

The first prints the latest version of `@modelcontextprotocol/ext-apps`, which can be set beside the plugin's pin of 1.2.2. The second confirms that the Cloudflare template at `cloudflare/ai/demos/remote-mcp-authless` still exists by requesting its `src/index.ts` and extracting the `sha`. Both pins were last verified in 2026-03, so these commands show whether either has drifted since.